**Q: Why would a timeline tool want to know how I obtained my documents? I was told the claude-for-legal chronology skill asks that up front.**

Documents obtained in litigation can carry limits on how they may be used. Before working with a set of litigation documents, the chronology skill in Anthropic's litigation-legal plugin tells Claude to ask: "Were any of these documents obtained through disclosure or discovery in legal proceedings?" If they were, you are asked to confirm one of three things: the use is within the proceedings in which they were disclosed, you have permission or consent, or the documents are now public. Without that confirmation, the skill raises this flag: "⚠️ Disclosed documents may have use restrictions. Confirm this use is permitted before proceeding."